Consider this JSON body, returned by the Claude API with HTTP status 200:

```json
{"type": "workspace_member_deleted", "user_id": "user_01WxYzAbCdEfGhJkMnPqRsTu", "workspace_id": "wrkspc_01AbCdEfGhJkLmNpQrStUvWx"}
```

It says that the user whose ID carries the `user_` prefix was removed from the workspace whose ID carries the `wrkspc_` prefix. A body of this shape is the example success response of Delete Workspace Member, the beta organization endpoint called with `DELETE /v1/organizations/workspaces/{workspace_id}/members/{user_id}`.